"Save this somewhere sensible" is what a game studio's producer keeps saying, about videos, scripts and shared notes alike. The goal is constant but the right destination changes.

Anthropic's "The Complete Guide to Building Skills for Claude" calls this Pattern 4, context-aware tool selection: same outcome, different tools depending on context. Its key techniques are clear decision criteria, fallback options, and transparency about choices. The sample file-storage skill picks among MCPs (connections to services) with a decision tree:

```
1. Check file type and size
2. Determine best storage location:
   - Large files (>10MB): Use cloud storage MCP
   - Collaborative docs: Use Notion/Docs MCP
   - Code files: Use GitHub MCP
   - Temporary files: Use local storage
```

The sample then calls the appropriate tool, applies service-specific metadata, generates an access link, and explains to the user why that storage was chosen.